**I'm new to moderation work and was poking around the content moderation recipe in claude-cookbooks. How is that sample Northwind Media policy laid out, and what does it say should happen when content breaks a rule?**

The Northwind Media community content policy, a sample file in the content moderation recipe of Anthropic's claude-cookbooks repository, is organized as numbered clauses under four headings: Conduct, Privacy, Spam and promotion, and Reviews. Every clause names one of two outcomes, which are removing the content or flagging it for review. Clause 2.1, for instance, removes content exposing anyone's personal information, such as addresses, phone numbers, emails or account numbers, and clause 3.1 removes primarily promotional content. Clause 4.1 takes the other route: a product review showing signs of an undisclosed paid or incentivized origin is flagged for review.